**Since our coordinators do the actual data collection, they're the ones answerable for data quality, aren't they?**

Not according to the example wording in the NIH/FDA clinical trial protocol template from Anthropic's anthropics/healthcare repository. Its example text for Section 10.1.9.1 makes data collection the responsibility of the clinical trial staff at the site, working under the supervision of the site investigator. It then says: "The investigator is responsible for ensuring the accuracy, completeness, legibility, and timeliness of the data reported." Staff collect the data, and the investigator answers for those four qualities of what gets reported. This passage is example text, provided as a guide that authors customize as needed for their trial.